Consultant Ingrid works from Oslo but runs Claude Code inside a container on a remote server. She scheduled a morning summary for nine o'clock, and it showed up at a different hour on her wall clock.

The cause is the time zone. Session-scoped scheduled tasks in Claude Code, which are prompts set to run on a schedule inside a session, use the time zone of the machine or container that runs Claude Code. The cron expression below means 9am in that zone, wherever Ingrid happens to be sitting:

```text
0 9 * * *
```

If the container's zone differs from hers, she needs to work out which hour there matches 9am in Oslo and schedule the task for that hour. When Claude Code runs on her own laptop, the laptop's zone applies.